`TLS certificate changed since you connected` is a Claude Code message that asks the user to run `/login`. On Claude for Government, where Claude Code is in early access, it likely means the gateway certificate was renewed or the agency's TLS inspection presents a different one. Confirm the new certificate fingerprint with your Anthropic representative, or with the team that runs the inspection, and send it to users. Each user then runs `/login` at the Claude Code prompt, accepts the fingerprint, and signs in again.